A company resells a sales-coaching assistant and charges customers by tokens. Its dashboard logs `usage.input_tokens` and `usage.output_tokens` from each response, and since long chats began being summarized, the logged totals fall short of the bill.

The cause is threshold compaction on the Claude Messages API (beta, header `compact-2026-01-12`), which summarizes older context at a token trigger. The top-level counts leave the compaction step out and add up only the non-compaction iterations. Tokens consumed and billed come from summing every entry in `usage.iterations`.

```json
{
  "usage": {
    "input_tokens": 23000,
    "output_tokens": 1000,
    "iterations": [
      { "type": "compaction", "input_tokens": 180000, "output_tokens": 3500 },
      { "type": "message", "input_tokens": 23000, "output_tokens": 1000 }
    ]
  }
}
```

The dashboard would record 23,000 input and 1,000 output tokens here, missing another 180,000 and 3,500. The real totals are 203,000 input and 4,500 output.